# Before and After: Behavior That Claude Code 2.1.154 Changed

Claude Code 2.1.154 was the release that introduced Claude Opus 4.8, which defaulted to high effort and offered `/effort xhigh` for the hardest tasks. Several existing behaviors changed alongside it.

| Area | Before 2.1.154 | In 2.1.154 |
|---|---|---|
| `/simplify` | Ran the full `/code-review --fix` bug-hunting review | Runs a cleanup-only review and applies the fixes |
| `/effort` slider labels | "Speed" / "Intelligence" | "Faster" / "Smarter" |
| `claude mcp list`/`get` with piped output | Auto-approved and connected to unapproved `.mcp.json` servers | Shows them as `⏸ Pending approval` |
| Multiple-choice question prompt | Could be asked when Claude already had enough context to proceed | Reserved, according to the changelog, for decisions Claude genuinely cannot make itself |

The cleanup-only review that `/simplify` performs covers four things: reuse, simplification, efficiency and altitude.

Some changes were additions or new defaults. The lean system prompt became the default, with exceptions for Haiku, Sonnet, and Opus 4.7 and earlier. The `/claude-api` skill picked up support for Opus 4.8, plus guidance on the 4.7 → 4.8 migration. Stdio MCP (Model Context Protocol) servers, which run as subprocesses, began receiving both `CLAUDE_CODE_SESSION_ID` and `CLAUDECODE=1` in their environment.